**Our developers use Claude Code heavily, but I can't see a Claude Code artifact type in the analytics. Where are those counted?**

Look under `text/html`. In responses from the Claude API's Get Artifact Activity endpoint (`GET /v1/organizations/analytics/artifacts`), `artifact_type` holds a canonical MIME type rather than a product name. Examples include `text/markdown`, `application/vnd.ant.react` and `image/svg+xml`, and the value can also be `other`. Both Claude Code and Cowork artifacts report as `text/html`, so the type alone doesn't separate them. To isolate Claude Code, add `filter[]=product:claude_code`, or add `group_by[]=product` to get separate rows for each surface.